The Clear Street plugin, listed in the Claude marketplace for researching and analyzing stocks and options, has tools for finding and looking up instruments. Its tool list includes `search_instruments`, `screen_instruments`, `get_instruments`, `get_instrument_by_id` and `get_option_contracts`, which cover searching, screening, retrieving instruments and fetching option contracts.